A project manager is drawing up a schedule for an AI-assisted reporting tool. He has given most of the weeks to building it and one afternoon to agreeing on what it should solve.

The International Rescue Committee (IRC) spent its time the other way around in its Burkina Faso pilot. Kristy Crabtree, the IRC's Global Lead of Technology for Programs, told Anthropic that the IRC really understood the problem the Burkina Faso team was having and still spent a majority of its time defining that problem. Definition took a lot more time than developing the dashboard, an offline HTML file made by chatting with Claude and then changed through natural language. In Crabtree's words, "The dashboard was the easiest part of that process."